Priya, a product manager at a software platform, is scoping an integration and needs to tell her engineers which calls exist for working with Anthropic's versioned lists and whether their company is allowed to make them.

The answer lies in the Eligibility Lists endpoints, part of the Claude API's beta User Profiles area. They share the path `/v1/user_profiles/eligibility_lists`, and all three are GET operations:

```
GET /v1/user_profiles/eligibility_lists
GET /v1/user_profiles/eligibility_lists/{eligibility_list_id}
GET /v1/user_profiles/eligibility_lists/{eligibility_list_id}/content
```

The first, List Eligibility Lists, returns the versions of a list. The second, Get Eligibility List, reads one version. The third, Download Eligibility List, fetches that version's file. Access is restricted in the same way for each: only platforms that Anthropic has approved for this can call them, so Priya's plan depends on her company having that approval.